**Q: For a dashboard of how Claude is really configured per Slack channel, can I just render each channel's `settings` object?**

That would show an incomplete picture. In the Claude Tag API (beta, Claude Enterprise only), a channel's `settings` holds only what the channel itself stores. Anything inherited from its Slack workspace or from the organization's Slack defaults is left out, so the object isn't the channel's effective configuration.

The `enabled` key is the clearest case. A value of `null` doesn't tell you on or off; it means the channel inherits whether Claude is on. To get the real answer for your dashboard, read what applies in the channel rather than relying on the stored values.